An analyst at a manufacturing firm is preparing a briefing on industrial production in India. Her manager asks a simple question about the figures she plans to pull through an AI assistant: where do they originate?

She intends to use MoSPI from the Claude marketplace, and its listing answers the question directly. According to the listing, all data comes directly from the Ministry of Statistics and Programme Implementation (MoSPI), Government of India, via the eSankhyiki portal. The statement has two parts: the ministry is the origin of the data, and eSankhyiki is the portal through which it arrives. Because the listing says "all data," the claim covers industrial production along with the other national datasets, such as GDP, inflation and trade. She can tell her manager that the MoSPI listing names the ministry as the provider and eSankhyiki as the route.